Some setup problems come up for Claude Enterprise admins more often than others, and Anthropic's Customer Success team covers those frequent issues and their prevention in a webinar. The same session takes up how to extend what Claude can do, meaning the connectors, skills and plugins to turn on first and the configuration to make in three products: the Claude app, Cowork and Claude Code. Both topics belong to "Configuring Claude: Guidance for Enterprise Admins".